**Our support bot gets everything from "what are your hours?" to tangled billing disputes. Do I have to guess per request how much Claude should think? We call the Claude API from Go.**

No. Use adaptive thinking, in which Claude decides dynamically when to think and how much. It is the recommended thinking mode for Claude 4.6+ models: Fable and Mythos 5, 5.1 and 5.2, Opus 4.6 and later, and Sonnet 4.6 and later.

In the Anthropic Go SDK, these two pieces turn it on:

```go
adaptive := anthropic.ThinkingConfigAdaptiveParam{Display: anthropic.ThinkingConfigAdaptiveDisplaySummarized}

// inside anthropic.MessageNewParams:
Thinking: anthropic.ThinkingConfigParamUnion{OfAdaptive: &adaptive},
```

You still have a lever over spending. Combine adaptive thinking with the `effort` parameter to control the balance between cost and quality.